**Q: I've always heard batch APIs are stripped down to plain text prompts. How much do I lose with Claude's Message Batches API?**

Very little. It supports nearly all Messages API features, including most beta features. Prompt caching works, and so do server tools such as web search, web fetch and code execution.

The exceptions form a short list. These parameters are unsupported in batch requests:

- `stream`
- `speed`
- `fallbacks`
- `server_timeout_minutes`
- `max_tokens: 0`

Async tools are also unavailable in batches. If a shared request builder sets any of these for synchronous calls, leave them out when it produces batch requests.